The messages endpoint for Compliance API local sessions, `GET /v1/compliance/apps/sessions/local/{session_id}/messages`, needs a three-step response when its "Captured content" 503 keeps recurring for an organization with a customer-managed key. First, treat the error as persistent and stop paging through that organization's transcripts. Second, look up the key's status in your key management service. Third, on a later run, begin each session again without `page`, as messages cursors expire 24 hours after the first page of a walk. Other linked organizations' transcripts and session metadata everywhere remain available.